**Ending a Claude plan you bought on your computer**

Gareth, a bookkeeper, subscribed to Claude Pro at claude.ai in his browser. Tax season is over, and he has been searching his inbox for an unsubscribe link in an old receipt.

The control he needs is in Claude's own settings. For a Pro, Max, or Ultra plan bought on the web version of Claude (claude.ai) or in Claude Desktop for Mac, Windows, or Linux, the steps are:

1. Log in on a web browser or open the desktop app.
2. Click your initials or name in the lower left corner.
3. Select "Settings" from the menu.
4. Go to Settings > Billing.
5. Click the "Cancel" button.

Gareth keeps his paid plan until the current billing period ends. He should cancel at least 24 hours before his next billing date to avoid another charge.